**Q: I copied this line from the MCP weather example and I don't like cargo-culting arguments. What is `subscriptions=False` for?**

```python
mcp = MCPServer("weather", version="1.0.0", subscriptions=False)
```

That argument controls what the server claims about itself. In the Python SDK for the Model Context Protocol (MCP), passing `subscriptions=False` to `MCPServer` keeps the server from claiming to send list-change notifications.

The weather server in the MCP tutorial, which exposes the tools `get_alerts` and `get_forecast` and requires SDK 2.4.0 or higher, never sends such notifications. Setting the flag to `False` therefore stops it from advertising something it doesn't do. Keep the argument in your own code if your server likewise never sends list-change notifications.